After a difficult divorce, a high school history teacher decided he wanted help soon and did not want to wait weeks for a first appointment. He also needed someone whose specialty fit what he was going through and who accepted his carrier. The Rula Connector for Claude addresses both needs: users search by specialty and by insurance carrier, then browse licensed mental healthcare providers who fit. According to Rula, those providers can see a patient as soon as the next day. That timing is not guaranteed for everyone, because availability varies by location and insurance. The teacher would therefore see options shaped by where he lives and which plan he holds. The connector is not for emergencies; for emotional distress or a suicidal crisis, call or text 988, and for a medical emergency, call 911.